**How does the LSEG plugin for Claude evaluate a currency carry trade?**

Through its FX Carry Trade workflow, part of the FX & Macro group. The LSEG plugin for Claude evaluates carry opportunities using spot and forward curves. It maps carry-to-vol ratios, which set carry against volatility, across tenors, so the ratio can be seen at different horizons. It also assesses vol skew for risk signals. The plugin, including this workflow, is designed for analysts, portfolio managers, traders and strategists with active LSEG data entitlements.